At a camping-gear rental shop, the chat assistant on Claude Fable 5.2 assembles its system prompt from the date, a "summer" or "winter" mode, and instruction files that the developer wrote. Any of these can shift while a customer is still talking.

Rebuilding `system` this way conflicts with the Claude API's prefix check. Claude Fable 5.2 has preserved thinking, and thinking blocks sent back to it become invalid when `system` changes after they were produced. The code should stop changing `system`. The developer's own new instructions, such as a switch to winter mode, are appended as a system message, which is an entry in `messages` with `role: "system"`. New values, such as the date, are stated in the newest turn. One limit applies: this route is for the developer's own instructions. Text that other people can edit isn't sent this way and is handled differently.